# Calculated Data and Processed Data in the Allotrope Simple Model: A Comparison

The instrument-data-to-allotrope skill, part of the Bio-Research plugin in Anthropic's `anthropics/knowledge-work-plugins` repository, includes a field classification guide for mapping raw instrument output to the Allotrope Simple Model (ASM). The guide recognizes two kinds of computed value and tells them apart by where they came from. In its decision tree, a number worked out from other measurements is sent to `calculated-data-document`, and a result produced by a processing algorithm is sent to `processed-data-document`.

| | Calculated (derived) data | Processed (analyzed) data |
|---|---|---|
| Origin | Computed from other measurements in the same analysis | An algorithm or processing method applied to raw data, such as peak integration or cell classification |
| Container | `calculated-data-aggregate-document` | `processed-data-aggregate-document` |
| Supporting record | `calculation-description`, included when possible | Processing parameters in `data-processing-document` |

On the calculated side, every field type that the guide lists shares one ASM field, `calculated-result`. Those types are viability %, concentration read from a standard curve, the 260/280 ratio, relative quantity, % recovery and CV%.

Processed results are more varied in shape. Integrated peak results form a peak list stored as `peak-list`, and the histogram of a cell size distribution is stored as `cell-diameter-distribution`. Baseline-corrected data, such as corrected spectra, and fitted curves have no named field in the guide's table; they are placed in the `processed-data-document`.

A standard curve shows the boundary clearly. The fit of the curve is processed data, while a concentration obtained from that curve (the guide's example is 125 ng/µL) is calculated data.